**Can other users on a shared box message my Claude Code session?**

*Several of us log in to the same dev machine under separate accounts. I figured any local process could write to my session's inbox. Is that right?*

No. Sessions belonging to another user on a shared machine can't deliver to your session's inbox socket, which is the endpoint Claude Code uses to receive cross-session messages locally. The mechanism differs by platform.

On macOS and Linux, Claude Code restricts the socket itself to your operating-system user. Native Windows takes a different route: every connection has to authenticate first, using a key that only your operating-system user is able to read. The result is the same on all three, and a colleague's sessions under their own account can't post to yours.